**An escalation ladder for network changes in the Anthropic Java SDK**

A Java application that calls the Claude API can adjust its networking at several depths. The rungs below run from the smallest change to the largest.

**Rung 1: change no code.** Unless told otherwise, the client follows the JVM's proxy settings. A flag such as `-Dhttps.proxyHost` on the launch command is picked up by default.

**Rung 2: name the proxy on the builder.** Give `proxy()` a `java.net.Proxy` object that holds the hostname and port:

```java
import java.net.InetSocketAddress;
import java.net.Proxy;

AnthropicClient client = AnthropicOkHttpClient.builder()
    .fromEnv()
    .proxy(new Proxy(Proxy.Type.HTTP, new InetSocketAddress("proxy.example.com", 8080)))
    .build();
```

The type name can mislead: `Proxy.Type.HTTP` carries HTTPS requests as well. When the proxy asks for a password, add a `proxyAuthenticator()` call to the same builder.

**Rung 3: override HTTPS/SSL, which most applications should skip.** The builder has `sslSocketFactory()`, `trustManager()` and `hostnameVerifier()`. The system defaults are the recommended choice, because they include special optimizations that a modified implementation can forfeit.

**Rung 4: bring a customized `OkHttpClient`.** Try the SDK's available network options before replacing the default client. If they don't cover the need, the replacement takes three steps:

1. Depend on `anthropic-java-core` in place of `anthropic-java`.
2. Copy the `OkHttpClient` class from `anthropic-java-client-okhttp` into your codebase and adapt it.
3. Build `AnthropicClientImpl`, or `AnthropicClientAsyncImpl` for asynchronous use, with the adapted client.